Nadia keeps two startup files for her command-line agent: one for local development and one for the release that she builds with `bun build --compile`. She made the split because she assumed that unpacking the embedded Claude Code binary would fail when nothing had been compiled.

The TypeScript Agent SDK makes the second file unnecessary. Its `extractFromBunfs()` function, imported from `@anthropic-ai/claude-agent-sdk/extract`, behaves according to where it runs. Inside a compiled executable, it copies the embedded binary out of the virtual filesystem into a per-user temp directory and returns the real path. Outside one, it returns the input path unchanged.

```typescript
import binPath from "@anthropic-ai/claude-agent-sdk-darwin-arm64/claude" with { type: "file" };
import { extractFromBunfs } from "@anthropic-ai/claude-agent-sdk/extract";

const cliPath = extractFromBunfs(binPath);
```

These lines, shown for macOS on Apple Silicon, run in both settings without modification. Nadia passes `cliPath` to the `pathToClaudeCodeExecutable` option of `query()` and deletes the duplicate file.